A freight-tracking agent works well in demos and is about to go live. Its hand-written Python loop treats any reply that isn't a tool request as a finished answer, and nothing stops it from making lookups indefinitely.

Two additions belong in a Claude API tool loop before production. One is handling stop reasons beyond `tool_use`. The `response.stop_reason` field says why a response ended, and `max_tokens` is one value that needs its own handling. The other is a cap on requests per turn. In this sketch, `send()` calls `client.messages.create`, and 10 is the developer's own limit:

```python
for _ in range(10):
    response = send()
    messages.append({"role": "assistant", "content": response.content})
    if response.stop_reason == "max_tokens":
        print("Stopped at max_tokens")
        break
    if response.stop_reason != "tool_use":
        break
    # run the tools and append their results here
```

The application should also decide what to tell the user when the cap is reached.